**Can I tell who created or last changed a federation issuer in our Anthropic organization?**

Yes. The Claude API's `FederationIssuer` object, which represents an OIDC provider trusted for workload identity federation, records both who and when. Three fields identify the actor:

- `created_by_actor_id`: who created the issuer.
- `updated_by_actor_id`: who last updated it.
- `archived_by_actor_id`: who archived it.

Each holds the actor's tagged ID, with a `user_` or `svac_` prefix, or null, so code that reads them should handle a null value. For timing, `created_at` says when the issuer was created and `updated_at` says when it was last updated, both as date-time strings. The updater field names only the most recent actor.